**New to OIDC here. My pod's token projection has an audience of `https://api.anthropic.com`. Do I need to repeat it anywhere on the Anthropic side?**

Yes, on the federation rule. Workload Identity Federation (WIF) uses that rule to decide which Kubernetes tokens may be exchanged for Claude API access. If the rule has no `audience` matcher, it also matches the cluster's default-audience tokens, and every pod already has one of those projected. Always require `audience` on the rule and use the same value on the pod, so Anthropic rejects default-audience tokens.

Pod side:

```yaml
- serviceAccountToken:
    audience: https://api.anthropic.com
    expirationSeconds: 600
    path: token
```

Rule side:

```json
"match": {
  "subject_prefix": "system:serviceaccount:inference:inference-worker",
  "audience": "https://api.anthropic.com"
}
```